The lobby screen at a climbing gym shows a daily greeting that a scheduled shell script requests from Claude. Right now the screen shows the whole JSON response, braces and all, and the developer wants only the greeting, with no quotation marks around it.

She can capture the Claude Messages API response in a variable and use the JSON tool `jq` to print the first text block, meaning the first item of the `content` array whose `type` is `"text"`:

```bash
response=$(curl -s https://api.anthropic.com/v1/messages \
  -H "Content-Type: application/json" \
  -H "x-api-key: $ANTHROPIC_API_KEY" \
  -H "anthropic-version: 2026-10-21" \
  -d '{"model":"claude-opus-5-6","max_tokens":16000,"messages":[{"role":"user","content":"Write a one-line greeting for climbers."}]}')

echo "$response" | jq -r 'first(.content[] | select(.type == "text")).text'
```

The `select` step keeps text blocks, `first` takes the earliest one, and `.text` reads its words. The `-r` flag strips the JSON quotes from the output.